Keys carrying `read:org_audit` are meant for security-audit integrations and never change anything. In a Claude Enterprise organization, such a key reads all `GET` endpoints of the Plugins API, archive downloads among them, together with the read endpoints of User management and of the Compliance API. Writes and marketplace validation are outside the scope. Read-only does not mean narrow, however: `read:org_audit` can also download the files of plugins kept in members' personal marketplaces, the plugin containers that individual members own.